**Four misconceptions about sending files to Claude through the Messages API**

**"Every file has to be uploaded first."** The Files API, which stores a file and returns an ID for reuse, is optional for text. A Python script can read the file and send its contents in a `text` block:

```python
client = anthropic.Anthropic()
with open("document.txt") as f:
    text_content = f.read()

response = client.messages.create(
    model="claude-opus-5-6",
    max_tokens=1024,
    messages=[{"role": "user", "content": [
        {"type": "text", "text": f"{text_content}\n\nPlease summarize this document."}
    ]}],
)
for block in response.content:
    if block.type == "text":
        print(block.text)
```

**"A Word file is a document, so it fits the `document` block."** That block does not support .docx or .xlsx. Convert either format to plain text and include the result in the message, as the script above does. The exception is a .docx with images in it. Turn that file into a PDF, which benefits from the built-in image parsing of Claude's PDF support and makes citations from the PDF possible.

**"Any picture format works in an `image` block."** The supported MIME types are `image/jpeg`, `image/png`, `image/gif` and `image/webp`. An uploaded image in one of those formats is referenced like this:

```json
{"type": "image", "source": {"type": "file", "file_id": "file_011CPMxVD3fHLUhvTqtsQA5w"}}
```

**"All file blocks share one shape."** Only `image` and `document` blocks put the reference inside `"source": {"type": "file", "file_id": ...}`. The `container_upload` block, used to send a file to the code execution tool, omits `source` and carries the ID at its top level:

```json
{"type": "container_upload", "file_id": "file_011CNha8iCJcU1wXNR6q4V8w"}
```